**Q: I do maritime work and none of the usual firm or in-house categories describe me. What happens when I set up the corporate-legal plugin?**

You describe your practice in your own words. The cold-start interview skill in the corporate-legal plugin (anthropics/claude-for-legal) names maritime among practices that don't fit its categories, along with international arbitration, public international law, amicus-only, academic consulting, pro bono panel, tribal court and military justice. It tells Claude to invite a free-form description and build the profile from that, flagging which template fields were filled, adapted or left empty because they don't apply. The skill's stated reason: "A profile built from a forced fit is worse than a sparse profile built from what's actually true."